# How to Track Remote Video, Sharing and Speakers with the Zoom Video SDK for Web

These steps follow the events reference in the Video SDK skill of the Zoom plugin, which is partner-built and lives in Anthropic's knowledge-work-plugins GitHub repository.

**1. Handle remote video first.** Register a handler for `peer-video-state-change`, which fires when a remote participant starts or stops video. The plugin's reference labels it critical: this is the event to use to render and remove remote videos. A named function lets you pass the handler to `client.off` later.

```javascript
const handler = (payload) => {
  if (payload.action === 'Start') {
    // render video for payload.userId
  } else if (payload.action === 'Stop') {
    // remove video for payload.userId
  }
};
client.on('peer-video-state-change', handler);
```

**2. Look up who the user is.** That payload holds only `action` and `userId`. A `Participant` object, which describes one person in the session, pairs the numeric `userId` with a `displayName` string and an optional `avatar` string. It also has the booleans `isHost`, `isManager`, `bVideoOn` and `muted`, among other properties.

**3. Listen for screen sharing.** When someone starts or stops sharing, `active-share-change` reports a `state` of `'Active'` or `'Inactive'` with a `userId`. When a peer's share state changes, `peer-share-state-change` reports an `action` of `'Start'` or `'Stop'` with a `userId`.

**4. Find the loudest speaker.** Changes in active speakers trigger `active-speaker`. The array it delivers contains `userId` and `displayName` for each speaker and is sorted by volume, so the first entry is the loudest.

```javascript
client.on('active-speaker', (payload) => {
  const loudest = payload[0];
});
```

**5. Unregister.** Pass the event name and the handler to `client.off`.

```javascript
client.off('peer-video-state-change', handler);
```